A developer saves a workspace's first Amazon S3 bucket, checks `slab/` and `safeguards-data/slab/` two minutes later, and finds nothing new. Setup may well have succeeded. The switch usually needs up to 10 minutes, sometimes more, and until it finishes the workspace's Sealed Safety Data might be sent to Anthropic-managed storage. The one exception, on Claude Platform, is an existing Legacy Zero Data Retention workspace receiving its first bucket. This delay is normal behavior for customer-owned storage in the Enterprise Frontier Safeguards (EFS) beta.